**My MCP client has two cached versions of one tool's schema and no schema at all for another tool. What do I base the parameter headers on?**

For the first tool, use the newer copy. SEP-2243, MCP's Final proposal on Streamable HTTP headers (created 2026-02-04), says clients MUST build `Mcp-Param-*` headers from the most recently obtained `inputSchema`, the tool schema whose `x-mcp-header` annotations mark which parameters get mirrored.

For the second tool, a client that has never obtained the `inputSchema` SHOULD send the request with no `Mcp-Param-*` headers. The server may reject that request if such headers are required, in which case the client SHOULD call `tools/list` and retry with the right headers. The current MCP specification supersedes the SEP's text wherever the protocol has since changed.